A 400 from the Claude API on a request that you're charging to a customer's linked Claude organization can come from the features that the request uses. With Linked billing, which is in beta, the Messages API (`/v1/messages`) can bill a customer, with one exception: requests that use billable code execution features are refused. The fix is to change who pays, so that your own organization covers any request that needs billable code execution.